**Q: Is it correct that LG CNS reaches Claude through AWS, and that this helps with its regulated clients?**

That's correct. LG CNS, the IT services arm of LG Group, accesses Claude through Amazon Bedrock. This lets the team run Claude inside the AWS security configurations that its enterprise customers already have in place.

For clients in regulated industries such as financial services, the arrangement changed the adoption discussion. Hyosup Bae, Director and Head of Build Center at LG CNS, described it like this: "The conversation shifts from 'Can we trust this model?' to 'How can we use a technology that is already within our security boundary?'" Anthropic's case study on LG CNS says that access mattered as much as model capability.